After the first draft of an itinerary, a cycling-tour customer asks that a certain review site be ignored from now on. The tour builder runs a lead agent with helpers for routes and lodging, and the developer would rather not restart the job.

In a multiagent session on Claude Managed Agents, the lead is the coordinator and the helpers are roster agents. Updating the tools of an idle session changes the coordinator's `web_search` and `web_fetch` domain lists for every thread from its next turn. The update can carry this entry, plus a similar one for `web_fetch`:

```json
{
  "type": "web_search",
  "name": "web_search",
  "enabled": true,
  "blocked_domains": ["reviews.example.com"]
}
```

Block-lists union, so both helpers lose that site as well. A roster agent's own lists stay as defined at session create. A site outside the lodging helper's own `allowed_domains` therefore remains out of its reach after the update.